**CSV import on the claude.ai tags page**

The tags page at `https://claude.ai/admin-settings/tags` lets an owner of a Claude Enterprise organization import a CSV file to add many values to a project tag key's list at once. A tag key is a reporting category such as `cost_code`, and its values are codes such as `CC-4410`. The import covers bulk loading, whereas the beta Admin API adds just one value with each request.